`core_metrics` collects the core productivity measures in each record of the Claude Code Usage Report, served by the beta Claude API endpoint `GET /v1/organizations/usage_report/claude_code`. It contains three plain numbers, `commits_by_claude_code`, `num_sessions` and `pull_requests_by_claude_code`, and one nested object, `lines_of_code`. That inner object holds `added` and `removed`, the totals of lines Claude Code added and removed across all files.

```json
"core_metrics": {
  "commits_by_claude_code": 8,
  "lines_of_code": {
    "added": 342,
    "removed": 128
  },
  "num_sessions": 15,
  "pull_requests_by_claude_code": 2
}
```